Spotify's Claude Code agent is driven by plain-text descriptions of code transformations, replacing the abstract syntax tree (AST) scripts that engineers once had to write. There are two ways to start it. For large-scale migrations, prompts are version-controlled in Git, and Spotify's internal orchestration triggers the agent across repositories. For individual tasks, engineers talk to an internal Slack bot that launches the agent in the background. Anthropic's case study reported that hundreds of Spotify engineers were interacting with it.